`model`, `context_window`, `inference_geo` and `speed` are dimension fields on rows from the legacy Claude Enterprise endpoint `GET /v1/organizations/analytics/user_usage_report` (scope `read:analytics`). Each is null unless it is listed in `group_by[]`. `context_window` is `0-200k` or `200k-1M`, `inference_geo` is `global` or `us`, and `speed` is `fast` or `standard`. Grouped rows can still hold nulls: `model` for usage not attributed to a specific model, such as code execution or some flat fees; `context_window` where there is no tier, such as code execution; and `inference_geo` where the region is not set, which are the rows `inference_geos[]=not_available` matches.

```bash
curl -G https://api.anthropic.com/v1/organizations/analytics/user_usage_report \
    -H "Authorization: Bearer $ANTHROPIC_API_KEY" \
    -d 'starting_at=2026-09-01T00:00:00Z' \
    -d 'group_by[]=model' \
    -d 'group_by[]=speed'
```